**Q: I typed "write an AI policy for my nonprofit" into Claude and it feels like I'm leaving things out. What belongs in the prompt?**

Two things: your context and the sections you want. For context, Claude Academy's example states the organization's size (75 staff, 200 volunteers), the population served (minors aged 12-18 receiving mental health support), the sensitive data handled, donors' expectation of transparency, widely varying staff AI skills, and concern about bias affecting vulnerable people.

It then lists five sections:

- Governance structure
- Data privacy and protection
- Appropriate use cases: approved, prohibited, and gray areas needing case-by-case review
- Staff guidelines
- Ethical considerations

Each section gets specifics. Governance, for instance, asks who approves AI tool adoption, and prohibited uses include clinical decisions and automated beneficiary assessments.